**I've got a `try`/`catch` waiting for the Claude API to reject requests where the prompt plus `max_tokens` exceeds the context window. It never fires. What am I missing?**

That case isn't a rejection. If input plus `max_tokens` is larger than the context window, the Claude API accepts the request. Should generation actually reach the window's limit, it stops, and the response carries this stop reason:

```json
{"stop_reason": "model_context_window_exceeded"}
```

Check `stop_reason` on the response instead of waiting for an exception. Thinking matters here because both new thinking and kept thinking blocks from earlier turns use the window. To see how large a conversation is before you send it, measure it with token counting.